**Q: We'd like a script to add new workspaces to our OpenTelemetry destination in Claude Console. We have a Console Admin API key and API keys are allowed to do sensitive actions. Good to go?**

That key won't work for this job. Even with **Allow API keys to perform sensitive actions** on, a Console Admin API key can't add, change, or delete an OpenTelemetry destination, or change which workspaces it covers, because the key belongs to no user or service account. Your script's Admin API request falls under that limit:

```
POST https://api.anthropic.com/v1/organizations/telemetry_destinations/{destination_id}/workspaces/{workspace_id}
```

Send it with an `org:admin` access token instead. If the script can only carry an API key, use a personal key or service account key scoped to the organization.